The thesis scorecard in Anthropic's thesis-tracker skill (anthropics/financial-services repository) is a running table that Claude maintains, with one row for each pillar, or supporting argument, of an investment thesis. Its columns are Pillar, Original Expectation, Current Status and Trend. The skill's sample rows show trend labels such as Stable, Concerning and Watch:

```markdown
| Pillar | Original Expectation | Current Status | Trend |
|---|---|---|---|
| Revenue growth >20% | On track | Q3 was 22% | Stable |
| Margin expansion | Behind | Margins flat YoY | Concerning |
| New product launch | Pending | Delayed to Q2 | Watch |
```